Priyanka, a platform engineer, supports three teams that use Claude Code through different clouds. She copied one team's model value into another team's configuration and now wonders whether that identifier means anything there.

The `model` setting in Claude Code accepts two kinds of value. One is a model alias, a short name such as `opus` or `sonnet` that spares you exact version numbers. The other is a model name, and its format depends on the provider:

- On the Anthropic API, it is a full model name, such as `claude-opus-5-5`.
- On Amazon Bedrock, it is an inference profile ID or ARN.
- On Microsoft Foundry, it is a deployment name.
- On Google Cloud's Agent Platform, it is a version name.

Priyanka can therefore give each team an alias, or enter the model name in the form that the team's provider expects.